A meal-kit subscription service lets customers log in with their Claude accounts. A nightly job needs a current ID token for each customer, and at 3 a.m. nobody is around to click through a login page.

Sign in with Claude, which is in beta, handles this with a refresh token. A refresh gives the app a new ID token (the signed token that identifies the user) without sending the user back to Claude. Two settings are required. First, turn on **Offline access** on the app's **Permissions** tab. Second, add `offline_access` to `scope` in the authorization request, Step 1 of the sign-in flow:

```python
"scope": "openid email offline_access",
```

The approval page then asks the customer to let the app keep this access without signing in again, and the code exchange response adds a `refresh_token`. The token belongs to a sign-in connection that the developer or the customer can end.